Months of experiments have left Ingrid's team unsure what exists in their workspace, and she has been tracking IDs in a spreadsheet that is already out of date. The Claude Managed Agents API can answer directly. Its resources (agents, environments, sessions, vaults and credentials) share one pattern of lifecycle verbs: list, retrieve, update and archive, with delete available for only some of them. For agents, the Python SDK calls look like this, where `agent` is one she created earlier:

```python
from anthropic import Anthropic

client = Anthropic()
listed = client.beta.agents.list(limit=5)
print(f"workspace has at least {len(listed.data)} agents")

retrieved = client.beta.agents.retrieve(agent.id)
print(f"retrieved agent: name={retrieved.name} version={retrieved.version}")
```

List results arrive in `.data`. With `limit=5`, the count is a lower bound on the number of agents in the workspace. The retrieved object exposes fields such as `name` and `version`.